**Reaching the words and the failure reason**

What a greeting card company wants from its bulk run is simple: the verse Claude wrote for each card, or the reason there is none. Its Java developer prints whole response objects and trims them by hand with string matching.

The Java SDK for Claude's Message Batches API (asynchronous Messages API processing) has a direct path to both. For a succeeded request, `ok.message().content()` holds content blocks; `block.text()` is present on a block that contains text, and `text.text()` gives the words. For a failed request, the error is at `failed.error().error()`.

```java
try (StreamResponse<MessageBatchIndividualResponse> results =
        client.messages().batches().resultsStreaming(batch.id())) {
    results.stream().forEach(response -> {
        String id = response.customId();
        response.result().succeeded().ifPresent(ok ->
            ok.message().content().forEach(block ->
                block.text().ifPresent(text -> System.out.println(id + ": " + text.text()))));
        response.result().errored().ifPresent(failed ->
            System.out.println(id + ": " + failed.error().error()));
    });
}
```

A result can also be `canceled()` or `expired()`, and an expired request must be resubmitted.